**Q: Sherlock and Lumos at Money Forward: what do they do?**

They are two internal tools that Money Forward, one of Japan's largest cloud-based financial software companies, built with Claude Code. Anthropic's case study describes both. Sherlock is for incident response: it helps investigate incidents by searching logs and surfacing past cases. Lumos is an AI agent that automatically fixes Kubernetes issues and submits a pull request (PR) within five minutes. The two differ in how far they go. Sherlock supports an investigation, while Lumos produces a fix and submits it as a PR.